**How the run1-toml difference report qualified the rulebook's wins**

The run1-toml difference report, in Anthropic's code-migration-kit-with-claude-code repository, awarded the migration rulebook nine of 14 verdicts when comparing two TypeScript ports of toml 0.10.2's `encoder.py`. It called those wins real and singled out rows 5, 7 and 10 as decisive and evidence-backed. It also qualified them: four of the nine rested on the general posture of rulebook section S0 ("translating, not improving") rather than on a specific written rule. Both rows won by the scratch baseline, and the row where both ports were wrong, fell on questions the rulebook never answered.